**Q: I'm new to Claude Platform. When I add a service account to a workspace, I have to pick a role. Is it just a label, or does the choice change anything?**

The choice matters in two ways. First, the `workspace_role` determines what the service account can do in that workspace. Second, it determines which workspace-scoped permissions the service account can be granted when it authenticates through federation.

You set the role in the body of the Claude API call `POST /v1/organizations/workspaces/{workspace_id}/service_accounts`, choosing among `"workspace_admin"`, `"workspace_developer"`, `"workspace_restricted_developer"` and `"workspace_user"`. The role applies to the workspace named by `workspace_id` in the path. Making the call requires an OAuth access token with the `org:admin` scope, and Admin API keys are not accepted.